**Zoom RTMS webhook payload fields**

`rtms_stream_id`, `server_urls`, `meeting_uuid` and `signature` are the four payload fields that the Zoom plugin's RTMS webhooks reference defines. `rtms_stream_id` is the unique stream identifier. `server_urls` is the WebSocket signaling server URL. `meeting_uuid` is the meeting's unique identifier and is needed for the signature. `signature` is a pre-computed auth signature, offered as an alternative to self-generating one.

```json
"meeting_uuid": "meeting_uuid",
"rtms_stream_id": "stream_id",
"server_urls": "wss://rtms-sjc1.zoom.us/...",
"signature": "auth_signature"
```